**Questions and answers on the argument of "Claude for the legal industry"**

**Why does Anthropic say that firms and legal departments should consider AI now?**

In its guide "Claude for the legal industry," Anthropic describes two developments happening at the same time. Legal work is getting harder to deliver, and AI has grown into something usable. In the guide's words, "AI has matured from a curiosity into a practical tool that can help with all three."

**What are the "three" problems in that sentence?**

They are the ways in which the guide says the work has become more demanding. One concerns the matters themselves, which are more complex. Another concerns clients, who expect work to be turned around faster. The third concerns staffing, since hiring has become more difficult than it once was. Anthropic cites these pressures when it says that the legal profession has reached an inflection point, or turning point.

**Who does the guide expect to benefit?**

Its claim is specific: "Firms and legal departments that adopt it thoughtfully now will be better positioned for what comes next." This is Anthropic's forecast, and it applies to organizations whose adoption of AI is thoughtful.

**What does the guide offer a reader who wants to act on that argument?**

A reader deciding how to bring Claude into a firm or legal department gets three things. The guide shares tips for rolling out Claude inside an organization, it offers customer examples drawn from across the legal industry, and it walks through each product.